**Q: Does changing `model` count as editing the conversation?**

No. With preserved thinking on the Claude API, each `thinking` block's `signature` covers a conversation record, and the prefix check tests whether the conversation before the block still matches it. The request's `model` field sits outside that record. Going from `claude-opus-5` on one turn to `claude-fable-5-1` on the next is therefore not an edit, and a model switch on its own never fails the prefix check.

A switch is still examined, by a separate test. The model check runs first and asks whether the new model can read blocks from the model that produced them. That test decides whether the earlier reasoning gets used; as of 2026-09-03, blocks the new model cannot read are dropped from that request.